**Q: I run several subagents in Claude Code and they blur together on screen. Can I tell them apart visually?**

Give each one a `color` in its frontmatter. The field sets the display color that the subagent has in the task list and in the transcript. Eight named values are accepted: `red`, `blue`, `green`, `yellow`, `purple`, `orange`, `pink`, and `cyan`.

```yaml
---
name: code-reviewer
description: Reviews code for quality and best practices
color: purple
---
```

With this file, `code-reviewer` shows up in purple, and you could assign `cyan` or `orange` to another subagent to set it apart. The field is optional.